**Q: A colleague told me Zoom's `phone_peering:master` is read-only, just for looking at subaccount numbers. True?**

A: That's mistaken. The Zoom plugin's classic OAuth scopes reference in `anthropics/knowledge-work-plugins` describes `phone_peering:master` as "View and manage subaccounts' E164 numbers sent via peering API," and its associated APIs include changes as well as lookups. The two listing APIs are List peering phone numbers and List carrier peering phone numbers. The three that modify data are Add peering phone numbers, Remove peering phone numbers and Update peering phone numbers. Your colleague is right that this classic scope is aimed at subaccounts. The peering scope described as view only is `phone_peering:read:admin`.